**`server-side-fallback-2026-07-01` stays on the rebuild request**

`server-side-fallback-2026-07-01` is the beta header for server-side fallback, and it belongs on the create request that you send after a fallback model answers on a Claude API message thread (beta). That request carries the entire conversation, the fallback model's response, and your next message. Treat its response like any other: check `stop_reason` for `"refusal"` or `"schema_enforcement_failed"`, then look in `usage.iterations` for a `fallback_message` entry. If neither stop reason applies and the entry is absent, continue the new thread from that response's `id`.